**Weird one: every sample reply in my prompt happens to open with an apology, and now Claude's replies do too. What went wrong?**

That looks like an unintended pattern picked up from your samples. Examples strongly steer the output of current Claude models (Claude 4.6 and later models, and Claude Haiku 4.5), so a trait shared by all of them can be taken as part of what you want. Two qualities guard a few-shot example set. It should be diverse, covering edge cases and varying enough that Claude doesn't pick up unintended patterns. It should also be relevant, closely mirroring your actual use case. Rewrite the samples with different openings, add an edge case or two, and keep each one close to the requests your application really handles.